A backend developer named Tunde remembers that somewhere in his offline references there is a paragraph about a database setting, but he cannot recall which page holds it. He wonders how much of that hunting Claude could do for him if it were connected to his documentation app.

With the Dash plugin from the Claude marketplace, Claude can do four things with Dash, the macOS API documentation browser. It can list the installed docsets, which are the documentation sets kept in Dash. It can search across documentation and code snippets. It can load full documentation pages. It can also enable full-text search for specific docsets. For Tunde, that means Claude can check that his PostgreSQL docset is installed, turn on full-text search for that docset, run a search, and then load the whole page that matches.